Settings in Claude Code merge across four scopes: managed, user, project and local. Managed settings apply first when they are present. Among the other three, the closer scope overrides the broader one, in the order local, then project, then user. Running `/status` shows which settings sources are active, including whether managed settings are in effect.